Completion 13.6 percentage points higher than traditional onboarding, and roughly 2x retention with empathetic persona design, are figures that published research has shown for AI onboarding in comparable programs. They come from programs other than Wondr Health's and suggest what is possible rather than what has been achieved there. Anthropic's customer case study cites them as the research behind the design of Wonda, the AI coach Wondr Health built on Claude with Blank Metal, and as the outcomes Wonda is being built toward.